**Q: Where does a session's own telemetry show up on a Claude Code self-hosted runner? I left `--capacity` alone.**

The runner is the process that executes Claude Code cloud sessions on your hosts, and it runs each session in its own child process with its own OpenTelemetry metrics. How those metrics are exposed depends on `--capacity`.

You are on the default, `--capacity 1`. There the runner does no rewriting, and the session's child binds its own Prometheus endpoint on port 9464 as usual. Once you set `--capacity` above one, the runner rewrites how the child metrics are exposed, so revisit your scrape setup if you raise it. Self-hosted environments are in public beta on Team and Enterprise plans.